**I got a plugin from a marketplace, and Claude Code says `Bundled MCP server "<name>" was not started: it needs configuration`. I'm new to this. Where do I enter the configuration, and when does the server come up?**

Use the `/plugin` panel inside your Claude Code session:

1. Type `/plugin` and go to the **Installed** tab.
2. Select the plugin and choose **Configure**.
3. Supply the values and save.

After you save, `/plugin` closes and Claude Code reloads plugins. The MCP server starts once that reload applies. These steps are for a plugin that came from a marketplace, and the rest of the plugin works in the meantime.